**Q: When I correct Claude while showing it a task, does every correction end up as a point where the finished skill stops and asks me?**

Not every one. According to the `build-agent` skill in Anthropic's Small Business plugin, the corrections an owner makes during a walkthrough usually mark the judgment points, but they fall into two kinds. A definite statement, such as "no, not that one — we skip anything under USD 50," is a rule, and rules belong to the fixed part of the new skill. A hesitant answer like "hmm, depends" signals an approval gate, a step where the owner has to decide. How firmly the owner speaks is what separates the two cases.